After Claude's first answer arrives, it pays to keep going: ask a follow-up question, challenge whatever seems off, and sharpen the description of what you want. That first reply works best as a starting point. Anthropic gave this advice under the heading "staying in the conversation" in its February 2026 AI Fluency Index report, where iteration and refinement correlated more strongly with every other fluency behavior in Claude.ai conversations than anything else did. The link was a correlation, with no cause established.